**Loading OAuth authorization server metadata without OpenID Connect Discovery (C# MCP server)**

Suppose the authorization server that issues tokens for your C# Model Context Protocol (MCP) server publishes its metadata at `https://auth.example.com/.well-known/oauth-authorization-server`. The `Authority` option of ASP.NET Core's `AddJwtBearer` won't look there, since it searches for OpenID Connect Discovery metadata and nothing else. Point the bearer authentication straight at the URL instead, using `MetadataAddress`:

```csharp
.AddJwtBearer(options =>
{
    options.MetadataAddress =
        "https://auth.example.com/.well-known/oauth-authorization-server";
})
```